On her first week at a market research agency, Hana inherits a colleague's project. She knows that several bulk jobs were sent to Claude, but she has no record of their IDs and mostly cares about the newest one.

Those bulk jobs are Message Batches, groups of Message creation requests sent together through the Claude API. The endpoint named List Message Batches shows her what exists:

```
GET /v1/messages/batches
```

This call lists all Message Batches within a Workspace, and the path needs no batch ID. The order helps Hana too, since the most recently created batches are returned first. The job her colleague created last appears at the top of the list, and older ones follow it.